`tool_result` is the content block that carries the output of a `view` command back to Claude when the text editor tool is used on the Messages API. The `view` command reads a file or lists a directory, and the developer's application is what executes it. To deliver the output, the application continues the same conversation with a new message, gives that message the role `user`, and puts the `tool_result` block inside it.